Monthly API credits, which are included with Claude Max, Ultra, and Team plans, are affected in two ways when the plan is cancelled or refunded. New monthly credits stop being issued. Credits that the account already holds remain usable until they expire, and these credits expire at the end of each billing cycle. The outcome is the same for a cancellation and for a plan refund.